The night before onboarding new analysts, a team lead ran a check on her Claude Code plugin catalog, saw it pass, and announced that everything was ready. The next morning one plugin wouldn't install, because Claude Code couldn't fetch it from the location listed.

The check was `claude plugin validate`, run against her plugin marketplace, whose entries live in `.claude-plugin/marketplace.json`. It reports errors and warnings such as duplicate plugin names, unknown keys, or a `source` that matches no type. A pass doesn't guarantee a working plugin: errors can still appear when a plugin is installed or loaded, and a failure to fetch its `source` is one example. Before announcing a change, she should add the marketplace with `claude plugin marketplace add`, install the plugins herself, and run `claude plugin list`, which shows any plugin that failed to load together with its error.